**Q: Does the Claude marketplace page for Blackthorn Forge MCP spell out the name of every tool?**

No. The Tools list in the Claude marketplace listing for Blackthorn Forge MCP, Blackthorn's MCP server for Salesforce events, names four:

```
salesforce_sobject_create
salesforce_sobject_get
salesforce_sobject_update
salesforce_soql_query
```

Three share the prefix `salesforce_sobject_` and end in create, get and update. The fourth, `salesforce_soql_query`, refers to SOQL, Salesforce's query language. Blackthorn's stated totals are much higher than four: the listing says Claude gets 94 tools on connecting, and its headline says "over 100 available tools." The listing describes the wider toolset by category, such as reporting, forms and email.